# Support reply: "After compacting, Claude has no idea what we discussed"

**The report.** A developer's Python trip-planning assistant uses on-demand compaction, the Claude API beta that condenses a conversation into one signed `compaction` block. The developer calls `client.messages` and serializes content blocks by hand with `model_dump()`. Resending the block was rejected, so the code was changed to skip it. Requests then succeeded, but Claude no longer knew the itinerary.

**The reply.** Skipping the block hid one problem behind another. A later request without the block can go through with no error, yet Claude gets no summary. On models with preserved thinking, the omission also invalidates the thinking generated since the swap, and earlier thinking too unless the full history is sent again.

The original rejection came from serialization. A plain `model_dump()` adds `citations: null` and `text: null` to the block, and the API refuses it in that form. Serialize with `to_dict()` or `model_dump(exclude_none=True)`, or move to `client.beta.messages`, where `summary` is the compaction response:

```python
history = [{"role": "assistant", "content": summary.content}]
history.append({"role": "user", "content": "Add a day trip on Thursday."})
response = client.beta.messages.create(
    model="claude-opus-5-6",
    max_tokens=2048,
    betas=["compact-2026-09-04"],
    messages=history,
)
```

The first line overwrites the history because the returned message replaces everything the compaction request contained. Its `content` and `signature` must travel unedited. The API supplies the summary at that position, and the Thursday question reaches Claude as written.

Every request from here on needs the `compact-2026-09-04` header and exactly one `compaction` block at the head of `messages`. The code above gives the block its own `assistant` message. Making it the first content block of the first message works as well, whether that message is from `user` or `assistant`.